**Q: My colleague got a screen for buying credits while setting up Claude Tag, but I never saw one. What decides that, and can it be skipped?**

Claude Tag (Claude working in your team's Slack channels) shows the **Buy usage credits** step at `claude.ai/admin-settings/claude-tag` only when three conditions all hold: your organization is on a Team or self-serve Enterprise plan, it pays by card in US dollars, and it has no usage credits. The step adds credits to the organization's usage balance, which Claude's channel work draws from.

To buy, enter an amount and click **Buy now**, which charges the organization's saved payment method. You can also click **Skip**. In that case, buy credits at `claude.ai/admin-settings/usage` before your team starts tagging Claude, because on a Team plan nothing runs until credits are loaded.